**One member, two groups, different roles in Claude Enterprise**

Consider a "Custom" member of a Claude Enterprise organization who is in two groups, where one group's role grants Cowork and the other's doesn't. With Cowork enabled for the organization, the member has it, and the second role can't take it away. The same logic helps when someone needs access across multiple areas: memberships in several groups combine, or a single role spanning all the areas does the job. Both outcomes follow from custom role permissions being additive.